**Triage prompt in the Claude Cookbook vulnerability detection agent**

`TRIAGE_PROMPT` drives the triage step of the vulnerability detection agent, a Python Claude Agent SDK tutorial published in the Claude Cookbook on April 22, 2026. It goes to a fresh `query()` call and embeds two earlier outputs: the threat model under `## Threat model` and the find agent's results under `## Raw findings`. With both in the prompt, the agent checks every finding against the target code and the trust boundaries. `collect` is a notebook helper that returns the agent's text.

```python
TRIAGE_PROMPT = f"""\
Triage these findings against the source in this directory and the threat model
below. For each: verify it is real (cite the line), derive severity from
reachability across the trust boundaries in the threat model, and collapse
duplicates by root cause.

## Threat model
{threat_model}
## Raw findings
{findings_text}
"""
triaged_text = await collect(query(prompt=TRIAGE_PROMPT, options=triage_options))
```